Pasted as text, a toy company's unannounced price list is blocked from Claude chats. Attached as a phone screenshot, the same list passes. The developer who wrote the matching rule suspects a bug in her regular expressions.

Her code is fine. It runs as the AI security server for Inference hooks, the Claude Enterprise feature that asks such a server for an allow or deny verdict on each governed prompt. A prompt frame, the payload sent for a prompt check, can hold an attachment's metadata and extracted text, but no raw file or image bytes. Prompt checks therefore don't inspect image-only content, such as a screenshot of a document.

A related gap affects ordinary documents: the transcript might hold only the parts that Claude reads as text. Her rule can match only text that arrives in the frame.